**True or false: a self-check on the Claude Usage and Cost Analytics API**

These statements concern Claude Platform's beta Usage and Cost Analytics API, with its usage endpoint (`GET /v1/organizations/analytics/usage`) and cost endpoint (`GET /v1/organizations/analytics/cost`).

**1. "A week of per-minute data fits in one request."** False. With `time_bucket_width=1m`, a request spans 24 hours at most. The general ceiling is 31 days, and grouping by claude.ai project or project tag brings separate limits on the range, the bucket, and `ending_at`.

**2. "An hourly query ending at 15:43 UTC includes the 15:00 bucket."** False. The end of a range is rounded down, like the start. With `time_bucket_width=1h`, `2026-09-01T15:43:00Z` is handled as `2026-09-01T15:00:00Z`, and the response stops there. When no bucket width is set, both ends round down to the hour.

**3. "I can group the usage endpoint by `token_type`."** False. `token_type` and `cost_type` belong to the cost endpoint only. The usage endpoint already returns token counts by type.

**4. "Five dimensions plus `cost_type` and `token_type` is a valid cost query."** True. Those two sit outside the five-dimension limit on `group_by[]`.

**5. "Grouping cost by `model`, `cost_type`, and `token_type` gives eight rows per model."** True. Five rows have `cost_type` `tokens`, one for each token type, such as `cache_read_input_tokens`. The other three are `web_search`, `code_execution`, and `session_usage`.

**6. "An organization with a Priority Tier commitment never sees token cost for overflow traffic."** False. Only requests served under the commitment contribute zero token cost. Requests beyond the committed capacity are served at the standard tier and priced at the standard tier.